The Dx Devextreme plugin, which DevExpress made for the Claude marketplace, aims its DevExtreme skills at five targets. They are Angular, React, Vue, jQuery and ASP.NET Core Controls. The same five are named in the descriptions of individual skills, among them devextreme-button, devextreme-chat, devextreme-checkbox, devextreme-datagrid and devextreme-datasource.